Two nearly identical records appear whenever a Slack-driven task gets an identity token, and backend developer Oskar wonders whether tokens are being created twice.

In the Compliance API feed (`GET /v1/compliance/activities`), the pairing is by design. One mint through the Claude Tag mint broker produces two `ccr_agent_proxy_anthropic_oidc_token_minted` events: the broker's own report and the Claude Code agent proxy's record. Both carry the same `mint_jti`, a bare UUID that identifies the mint attempt. Each non-empty `mint_jti` belongs to at most one issued token.

Oskar pairs the events in Python and skips empty values, because `mint_jti` is empty for mints that did not travel through the broker and would otherwise lump unrelated events together:

```python
pairs = {}
for e in minted_events:
    if e["mint_jti"]:
        pairs.setdefault(e["mint_jti"], []).append(e)
```